**Why saving a diff may not accept it**

If a save in VS Code is refused, or closing with Save changes nothing, Claude Code shows a notification. The cause is a rule introduced on November 23, 2026, in version 2.1.331: a click or keystroke in the proposed (right) side must come first before saving counts as accepting a proposed diff. That release also stopped terminal-session diffs from taking keyboard focus when they open. To respond to one of those, use the terminal or click Accept.